**Decision guide: invoker and ingress settings in the Claude Gateway Terraform example**

The Terraform example for Claude Gateway on Cloud Run (anthropics/claude-code, `examples/gateway/gcp/terraform/`) has three access variables in `terraform.tfvars`: `invoker_iam_disabled`, `allow_unauthenticated` and `ingress`.

*Why does the invoker check need a decision?* Claude Gateway runs its own OIDC, so Cloud Run's invoker IAM check must be either opened or disabled.

*Can you disable the check?* If so, take the preferred path. It creates no `allUsers` binding and works under Domain Restricted Sharing (DRS).

```hcl
invoker_iam_disabled = true
```

*If not, does your organization accept `allUsers`?* On a normal org the fallback is fine. It grants `allUsers` the `run.invoker` role.

```hcl
allow_unauthenticated = true
```

*Is the organization under DRS?* DRS orgs reject `allUsers`, so set `allow_unauthenticated` to `false` there. A load balancer offers no way around this, because it does not bypass the IAM check.

*Does org policy block both paths?* Use the GKE track instead of Cloud Run.

*Should ingress be public?* No. `ingress` defaults to internal-only, which gives the service no public URL. Claude Code's `/login` only accepts gateway hosts on private addresses, so public ingress cannot serve clients. The consequence for setup is that the two-pass OAuth bootstrap has to be completed from inside the VPC, or from a corporate network connected through Private Service Connect (PSC).